The system prompt, held in the `system` field of a Claude Managed Agents agent, has a specific job when that agent uses dynamic workflows: a line in it tells the agent when to start a workflow run. A workflow run is a background execution in which the agent runs many agents in phases. This line accompanies the `workflows: {type: "enabled"}` setting in the `multiagent` configuration.